Number, ID and title are the three identifiers named in a set of tools for searching chunks (portions of text) inside a legal document or court case. The court case tool is `search-chunks-from-court-case-by-number`, while documents have two: `search-chunks-from-document-by-title` and `search-chunks-from-document-by-id`. This set of three is part of Vasara, the Claude marketplace plugin for case law and legislation in Lithuania and the EU.